**Scoping a PHP integration: which clouds, and is there an Agent SDK?**

*I'm writing an architecture proposal and need two yes-or-no answers. Does Anthropic's PHP library work with the big cloud platforms, and can we build on the Agent SDK from PHP?*

Yes to the first and no to the second. The Anthropic PHP SDK (`anthropic-ai/sdk`) includes a client for each of three platforms:

- Amazon Bedrock, through `Anthropic\Bedrock\MantleClient`
- Google Vertex AI, through `Anthropic\Vertex\Client`
- Microsoft Foundry, through `Anthropic\Foundry\Client`

The Agent SDK is not available for PHP, so leave it out of the PHP part of your design. Your proposal should also note that the platform clients don't all match the standard client's features. Through at least version 1.22.0, `MantleClient` and `Foundry\Client` have no `->beta` and don't accept `StructuredOutputModel` classes.